**Q: Is there some way to stop every Claude Code worktree from needing its own giant `node_modules`?**

Use `worktree.symlinkDirectories`. It exists to avoid duplicating large directories across git worktrees. Place it beside `sparsePaths`, the list of directories to check out, under the `worktree` key of the same `.claude/settings.json`:

```json
{
  "worktree": {
    "sparsePaths": [
      ".claude",
      "packages/api",
      "packages/shared"
    ],
    "symlinkDirectories": [
      "node_modules"
    ]
  }
}
```

With this in place, each worktree's `node_modules/` is a symlink pointing back to the main repository's copy, not a duplicate on disk. Claude Code reads both settings from the directory you start in, before it creates the worktree.